`https://api.anthropic.com` is the audience to request whenever a SPIFFE workload fetches a JWT-SVID (its identity as a signed JSON Web Token) for Workload Identity Federation with the Claude API. The value is always the same. It goes in spiffe-helper's `jwt_audience` setting, in a `FetchJWTSVID` call to the SPIFFE Workload API, and in the `audience` matcher of the federation rule that you create for your Anthropic organization.